Tom, an IT administrator at a school district on Claude Enterprise, meant to give a curriculum writer a $500 monthly cap. He typed `"500"` into his script, and the cap he created was five dollars.

The Claude API's beta Set Spend Limit method (`POST /v1/organizations/spend_limits`) reads the `amount` body parameter in the minor unit of the organization's billing currency, which is cents for USD. The value is a string holding a non-negative integer, so it has no decimal point and sits in quotes. $500.00 is written `"50000"`:

```json
{
  "amount": "50000",
  "scope": {
    "type": "user",
    "user_id": "user_01WxYzAbCdEfGhJkMnPqRsTu"
  },
  "period": "monthly"
}
```

Tom fixes the mistake by sending this body, because setting a limit for a scope and period that already has one overwrites it in place.